**Questions from a team adding task budgets to an agent loop**

The answers below concern task budgets, a beta feature enabled with the `task-budgets-2026-03-13` header on the Claude API, Claude Platform on AWS, Claude Models on Google Cloud and Microsoft Foundry. The team runs `claude-opus-5-6`, one of the supported models. A task budget is a token allowance, set as `task_budget` inside `output_config`, that the model reads as a running countdown. It is advisory, and `max_tokens` remains the enforced per-request limit.

*Our requests get bigger with every tool call. Will that drain the budget?*
Not by itself. The budget measures what Claude sees: thinking, tool calls, tool results and text. The size of the request body is not what it measures. An agent loop resends the whole conversation each time, so payloads grow, but the countdown falls only for tokens Claude generates and for content that is reaching it for the first time.

*Does each API call get its own budget?*
No. The budget belongs to an agentic turn, meaning everything Claude does in response to one user message that carries no tool results. A turn might consist of an opening request with the user's message and two more that return `tool_result` blocks. All three draw on one allowance.

*What starts a fresh budget?*
A user message with no tool results does. Today the countdown still counts earlier turns' history for as long as it stays in the context.

*Should we send the optional `remaining` field to keep the count accurate?*
Leave it out while your loop resends the full, uncompacted history. The server tracks the countdown in that case, and `remaining` defaults to `total`. The field is meant for clients that rewrite the history themselves.